The managed identity path is the Claude API federation route for five Azure platforms: VMs, VM Scale Sets, App Service, Functions and Container Apps. On each of them, the workload asks the platform's local token endpoint for a JSON Web Token (JWT) that Microsoft Entra ID issues for the workload's assigned managed identity. It then exchanges that JWT with Anthropic for an access token. Azure Kubernetes Service (AKS) is the exception: workloads there use Entra Workload Identity.